**Step-by-step instructions and exploring first in Claude Code**

Two of Anthropic's beginner tips for Claude Code concern larger pieces of work. "Use step-by-step instructions" means breaking a complex task into steps:

```text
1. create a new database table for user profiles
2. create an API endpoint to get and update user profiles
3. build a webpage that allows users to see and edit their information
```

"Let Claude explore first" means having Claude understand the code before any changes are made, using a prompt like `analyze the database schema`.